# Worked example: letting web_fetch follow URLs from one custom tool

Suppose an agent defined with the `anthropic_beta_agent` resource of the Anthropic Terraform provider (a public beta) has several custom tools, and one of them, named `lookup_docs` in this example, returns links that the agent should read. The goal is for the web_fetch tool to fetch URLs from that tool's results and from no other custom tool's results.

The setting involved is `client_tool_results`, inside the `url_sources` block at `tools.agent_toolset_20260401.configs.web_fetch`. It determines which custom tools' results supply fetchable URLs. By default it is "all"; the alternatives are "none", an `only` list or an `except` list. In Terraform these choices appear as four optional nested attributes: `all`, `except`, `none` and `only`. The neighbouring `server_tool_results` block uses the same four.

Since one tool is to be admitted, `only` fits:

```terraform
url_sources = {
  client_tool_results = {
    only = {
      tools = [{ name = "lookup_docs" }]
    }
  }
}
```

Several rules apply to this fragment. The name has to belong to a custom tool in the same `tools` array of the agent. Every entry in the list requires a `name` string, and that string is compared exactly, so `Lookup_Docs` would be a different name from `lookup_docs`. The `only.tools` list holds between 1 and 128 entries, and no two may share a name.

If `lookup_docs` is later removed, emptying the list is not the way to shut off custom-tool URLs, because an empty list is rejected. The setting that allows no tool's results is `none`:

```terraform
url_sources = {
  client_tool_results = { none = {} }
}
```